**Where OAuth credentials go after sign-in to Claude for Microsoft 365**

Once the Claude for Microsoft 365 add-in has traded an OAuth authorization code for tokens, neither token is ever sent to `pivot.claude.ai`, the host of the sign-in callback page. Both live in browser storage within the sandbox that Office provides for the add-in, and each has a limited audience. The token shown to the inference endpoint or MCP server it was issued for, and to no one else, is the access token. The one shown solely to the OAuth token endpoint is the refresh token.